While testing a Google sign-in for Claude in Excel, a cloud engineer notices a long code in the address that Google sends the browser back to. He wonders whether someone holding that code could obtain a token.

He is looking at the Vertex AI sign-in of Claude for M365, used when the add-in points at an organization's own Vertex AI endpoint. This sign-in returns Google's one-time authorization code to Anthropic's server at `pivot.claude.ai` in the query string, where request logs can record it. The code alone cannot be exchanged for a token, because the exchange needs the organization's OAuth client secret.

His task is therefore to keep the client secret out of the manifest URL query string. A credential placed there reaches `pivot.claude.ai` each time the add-in loads, and the server's request logs record it.